Dmitri is planning the upgrade of a C# sailing-club scheduler to Claude API version `2026-10-21`. To keep the change small, he intends to raise `Anthropic` to 13.0.0 now and deal with `Anthropic.Mcp` next month, provided the install succeeds.

A successful install proves little here. An earlier version of `Anthropic.Mcp` still installs next to `Anthropic` 13.0.0, but it can fail when it runs. This holds for all six companion packages: `Anthropic.Bedrock`, `Anthropic.Vertex`, `Anthropic.Foundry`, `Anthropic.Aws`, `Anthropic.GoogleCloud` and `Anthropic.Mcp`.

Each has a version 1.0.0 that needs `Anthropic` 13.0.0, so Dmitri moves `Anthropic.Mcp` to 1.0.0 in the same upgrade as the main package. A service calling a Claude model numbered 4.6 or lower on Amazon Bedrock should stay on its current SDK version, because `2026-10-21` is available there only for Claude 4.7 and later.